While browsing the Zoom Plugin in Anthropic's knowledge-work-plugins repository, a junior developer named Lindiwe finds both sample workflows and a table of endpoints. She is unsure which to trust for the exact spelling of a URL in her provisioning code.

The plugin's rest-api skill assigns them different jobs. Its SCIM2 reference file, `skills/rest-api/references/scim2.md`, is meant for endpoint discovery and inventory: finding which operations the Zoom SCIM2 API offers for users and groups, and what their paths are. Those paths are generated from the official Zoom API Hub `paths` object. The skill's `examples/` directory, which the file refers to as `../examples/`, is for orchestration patterns and is not the canonical source of path names.

Lindiwe therefore takes a path such as `/scim2/Users/{userId}` from the reference file and turns to `examples/` only for orchestration patterns.